# Glossary: three names in Claude's preserved-thinking results

Each `thinking` block that Claude returns carries a `signature` recording the model that produced it, the conversation record and the previous thinking block. On replay, the API runs the *model check* (does the current model read blocks from the producing model?) and then the *prefix check* (is the conversation before the block unchanged?). Three similar names come out of these checks.

**`model_binding_mismatch`.** The model check produces this entry. It is expected once a conversation has moved to a different Claude model, and it is unbilled. The model check has no error setting, so a block that the current model cannot read is dropped and the request is not rejected.

**`prefix_binding_mismatch`.** This entry belongs to the prefix check. Of the two binding mismatches, it alone is a finding about the harness, meaning the application code that builds requests. Filing `model_binding_mismatch` as a harness bug mistakes one check for the other.

**`thinking_mismatch_allowed`.** This can show up when the request leaves `prefix_mismatch_behavior` unset, and it means that the check was only recorded. It is not lasting permission, because a later request can receive a 400 instead.

**The setting behind them.** `prefix_mismatch_behavior` has the modes `"error"`, which makes history edits loud, and `"drop_block"`, which needs `adaptive` thinking. Its default differs by model and by surface, so production code chooses a value explicitly and then monitors the entries or the 400s.

**Visibility.** Without the beta `thinking-binding-controls-2026-08-01`, a response has no `input_transformations` and drops are silent. Silence in that case is no evidence that the history is clean.